**Help-desk triage: routing a "please set up CMEK" ticket**

Tickets about customer-managed encryption keys (CMEK) often land with someone who lacks the necessary role. CMEK lets Anthropic encrypt certain stored data with a key that the organization holds in its own cloud, and each Claude product reserves its setup for a specific role. Identify the product first, then assign the ticket.

| Product named in the ticket | Assign to someone with this role |
|---|---|
| Claude Platform | Organization Admin |
| Claude Platform on AWS | Admin |
| Claude Models on Google Cloud (Anthropic managed) | Claude Admin (`roles/claude.admin`) |
| Claude Enterprise | Owner or Primary Owner |

**When the requester isn't sure which product they have.** Ask them to open the Claude Console and look at the sidebar. The label **Account managed by AWS** means Claude Platform on AWS. That product keeps its key in AWS KMS, yet its CMEK setup is a separate one from the general AWS KMS setup, so note that in the ticket.

**When the ticket names the wrong key service.** A request for Claude Models on Google Cloud (Anthropic managed) should specify a Google Cloud KMS key, since that is the kind of key this product uses.

**When the requester wants to do it programmatically.** On Claude Platform, adding an encryption key and attaching it can also be done through the Admin API.

**When a Claude Enterprise ticket says the Primary Owner is away.** Either of the two roles qualifies, so an Owner can handle the setup.